Waiting for a set day on which last month's Claude Enterprise spend per project locks won't work, since no fixed date makes it final. A project's total or a tag value's total may differ on a later request, even when the first version reconciled with the overall total. Detecting that takes a stored copy of each monthly report and a repeat request for that month. This applies to Usage and Cost Analytics API reports by project and project tag, which are in beta.